Students on a high-school geometry tutoring site keep retyping their homework diagrams in words ("a triangle with one side marked 7"), and the descriptions lose half the detail. The developer would rather let them upload the picture and ask about it directly.

Vision in the Claude API handles this. With the TypeScript SDK (`@anthropic-ai/sdk`), the call is the usual `client.messages.create`, but the user message's `content` becomes an array of blocks: an `image` block with a `source`, plus a `text` block holding the question. That `source` is either a URL or base64-encoded data.

```typescript
const response = await client.messages.create({
  model: "claude-opus-5-6",
  max_tokens: 16000,
  messages: [
    {
      role: "user",
      content: [
        { type: "image", source: { type: "url", url: "https://example.com/image.png" } },
        { type: "text", text: "Which angle in this triangle is the largest?" },
      ],
    },
  ],
});
```